# Design note: how setting kinds shape a Config layout in Claude for Government

Planning which level sets what in Claude for Government starts from the kind of each setting. Values travel down a chain from the Anthropic default through the tenant, group and organization levels, and a setting's kind determines how they combine. The kind is fixed, and there are four: simple value, restriction (a limit that levels below the tenant can only tighten), collection and product switch. This note covers the three others, because each treats a lower level's entry in its own way.

**Simple values replace.** The most specific level that set the value wins, and most settings belong here. Lists are included: a lower level's list of network hosts takes the place of the one above. An organization that wants the tenant's hosts plus one more has to put all of them in its own list.

**Collections add up.** Connectors and plugins accumulate entries from every level. A tenant can supply shared entries, and an organization contributes only its extras.

**Product switches favor off.** A switch such as **Claude Desktop** turns a whole product on or off. When an administrator turns the product off at any level that applies to a person, an on at a lower level has no effect. A tenant that saves off for **Claude Desktop** has decided the matter for its organizations.

| Kind | Effect of a lower level's value |
|---|---|
| Simple value | Replaces the higher value |
| Collection | Joins the higher entries |
| Product switch | On can't undo a higher off |